An observability engineer at a game studio has to match Claude Desktop's log and metric exports to the transport that her collector accepts. She assumes that picking gRPC would move all of the traffic off HTTP.

The relevant key in Claude Desktop on 3P (third-party deployments) is `otlpProtocol`, labeled "OTLP protocol" and supported since version 1.2581.0. It sets the transport protocol for the OpenTelemetry exporters and is an enum with three values: `http/protobuf`, which is the default, `http/json` and `grpc`.

Her assumption does not hold. With `grpc`, some exports still go over HTTP to the same endpoint, the address in `otlpEndpoint`. The app's own events are one example. She should choose `grpc` only if her collector also accepts OTLP/HTTP at that address.